The full eval report viewer of the claude-api skill has two parts, `build-report.mjs` and its `lib/` directory, written together as `{build-report.mjs,lib/}`. It renders `report.html` for evals built with `/claude-api build-eval` and takes about 1 MB, whereas the lite builder `build-report-lite.mjs` takes 15 KB. One condition limits its use in a self-contained eval: the full viewer can be bundled into the committed eval directory only when its files are on disk.